# Glossary: five terms in the move from Claude Haiku 4.5 to Claude Haiku 5.5

**Adaptive thinking.** The mode in which Claude Haiku 5.5 itself determines when to think and how much. It is active by default. It takes the place of manual extended thinking, the style configured with `budget_tokens`, which Claude Haiku 5.5 rejects with an error.

**Effort.** The `effort` parameter moves a request along the trade between response quality on one side and speed and cost on the other. Setting it is optional. Claude Haiku 5.5 also accepts `thinking: {"type": "disabled"}` to switch thinking off when effort is `high` or lower, but `effort` is the better control for that trade.

**Refusal.** The outcome when a safety classifier declines a request to Claude Haiku 5.5. The response reports `stop_reason: "refusal"`. Server-side fallback isn't available for this model, so what happens next is up to the calling application's client code.

**Task budgets.** A beta feature that gives the model an explicit budget for an agentic loop, meaning a run of repeated model turns working toward one task. It matters after migration because context awareness tags, which were injected for Claude Haiku 4.5, are not injected for Claude Haiku 5.5.

**Thinking block clearing.** A way to remove older `thinking` blocks from a conversation's context. Claude Haiku 4.5 retained the blocks from the most recent turn only. Claude Haiku 5.5 retains the blocks from every earlier assistant turn and counts them as input tokens, so long multi-turn conversations are where clearing applies.